**1,024 hooks and 16,384 matcher characters per session**

At most 1,024 hooks and at most 16,384 matcher characters can be registered in one Claude Code session by skills that come from the same place. A plugin counts as one such place, as does a repo or the user's own folder, and the caps cover all of that place's skills. Claude Code 2.1.304 introduced these two numbers as its limit on skill hooks.